**The closing question of a fold check-in**

The check-in that Anthropic's single-agent-loop-kit holds after folding a subagent into the main agent ends with one question, placed under Need: "Keep it and go on to <next item>? keep and go on / keep and stop / fix / revert". The placeholder stands for the next item on the worklist. The person decides. After that, the item is ticked in `PLAN.md` with the numbers and their decision.